**What `linked_organization_spend_limit_reached` leaves unsaid**

`linked_organization_spend_limit_reached` signals that a request billed to a customer through Linked billing (Claude Platform, beta) was refused, without naming the reason. The candidates are:

* the spend cap that applies to the app
* the organization's **Monthly spend limit**, which covers all of its usage
* a lack of credit that can pay

Since the app can't view the cap either, the right response is to ask the customer to review all three.